**Two kinds of tool search failure keep turning up in our Claude API integration: some calls come back as 400s, others as 200s with an error inside. What's the rule?**

The status tells you when things went wrong. An HTTP 400 `invalid_request_error` means the request itself was faulty, so the Claude API never processed it. With the tool search tool, which lets Claude load tool definitions on demand, that happens when every tool is deferred (`defer_loading: true`) or when a `tool_reference` block names a tool that has no definition in `tools`.

An HTTP 200 carrying an error means the request was accepted but the search failed while running. That error sits inside the response's `tool_search_tool_result` block, so your code has to read the body to see it.